**The verbatim tail in client-side compaction**

A verbatim tail is the set of recent turns that client-side compaction retains after its summary. On Claude API models with preserved thinking, such as Claude Opus 5.5, those turns go out with text and tool calls but without `thinking` and `redacted_thinking` blocks. The strip is a deterministic function of the stored compacted transcript: every assistant turn older than the compaction boundary is sent without thinking. As a result, later requests carry the same bytes, and so do requests made after a restart.